A wedding planner's assistant sent an inquiry to a caterer through a contact form, and nobody was asked first. The agent's approval step covered only scripts and file uploads.

Sending a message is not a distinct member in the Claude SDK browser toolset (beta, Python and TypeScript). Purchases, sent messages and accepted terms all happen through ordinary members such as `type` and `left_click`, so the `confirm` callable, which the SDK runs before each call, can't single them out by name. For a person to approve such actions, those members belong in the set that `confirm` asks about:

```python
GATED = {"javascript_exec", "file_upload", "left_click", "type"}
```

A second limit remains even then. An approval covers the page as the last state report showed it, and the page can change before the call runs, so the planner's yes applies to what was reported.